"Can I just open a pull request that adds a new RPC method?" asks a developer whose client needs something like `tools/execute` in the Model Context Protocol (MCP). An ordinary pull request is the wrong route. A change of this kind needs a Specification Enhancement Proposal (SEP), the design document that specifies a feature or process and explains its rationale.

MCP requires a SEP for:

- A new, changed or removed protocol feature or method, including a new RPC method, a new capability negotiation field or a change to a transport
- Any change that is not backward compatible
- A change to message formats or schema structure
- An interoperability convention supported outside the core specification
- A governance or process change
- Anything controversial or with several plausible designs, such as a change to how authorization works

His new method falls under the first item.